Jobs keep slipping away from a media company's agent server, and always during the step in which a custom tool converts a large video with `execSync`.

The blocking call is a likely cause. In the Anthropic TypeScript SDK, the beta self-hosted environment worker, `client.beta.environments.work.worker({ ... })`, keeps each work item alive while it serves a managed-agents session. A custom tool whose `run` function blocks the event loop can cost the worker its work item. Typical offenders are a CPU-bound loop, `fs.readFileSync` and `execSync`.

The developer has two remedies. For file access and similar waiting, he awaits async APIs in place of the synchronous ones. For CPU-heavy work, he moves the job to a worker thread or a child process and awaits its result. An interrupt or the 325 s limit can still cancel a call, so the rewritten tool should also honor `context?.signal`, from the second argument of `run`.